Before a quarterly meeting, a security lead at a logistics firm wants one slide with two parts: the configuration actually in force for a division, and how that division's safeguards are doing at the moment.

Anthropic's Compliance API answers each part with its own call:

```
GET /v1/compliance/organizations/{organization_id}/settings
GET /v1/compliance/organizations/{organization_id}/security_posture
```

The `/settings` endpoint retrieves the effective settings for an organization. The `/security_posture` endpoint gets the organization's security controls together with their current results, which supplies the second half of her slide. These two paths name their placeholder `{organization_id}`, whereas the users, preferences and roles paths under `/v1/compliance/organizations` use `{org_uuid}`. She makes both requests for the division's organization and places the settings beside the control results.